**`claude self-hosted-agent-proxy`**

`claude self-hosted-agent-proxy` is the Claude Code command through which the self-hosted runner supports Claude Tag configurations on self-hosted environments. Version 2.1.353 added this support on December 18, 2026. Two conditions were attached at release: it was a public beta, and the platform was Linux.

```bash
claude self-hosted-agent-proxy
```